The head of a school district's IT department is drafting a three-year plan and wants to list a not-yet-final Claude feature as a permanent fixture. She assumes that anything released early will eventually become a standard part of the product.

That assumption does not hold for Claude. Features labeled beta or research preview are offered ahead of general availability, and not all of them graduate. Some do become a permanent part of Claude. Others never do, and Anthropic sometimes removes features that don't work out. This applies to both labels, including beta, the more developed stage. In her plan, she should record the feature as beta or research preview rather than as permanent, and note how staff would handle the same work if Anthropic removed it.